Searching the official release notes for any Ableton product is the first item in a list of four updates to a Claude plugin made by Ableton. The other three are knowledge base results that are more accurate and carry clearer article titles, better answers, and better search of video tutorials. The marketplace listing for Ableton Knowledge credits all four to v0.8.1 of the plugin.